**Q: I've been looking through `anthropics/commerce-agents`, and the shopping agent apparently runs on the Messages API, the Claude Agent SDK and Managed Agents. I'm a bit lost. When would I pick the Agent SDK version?**

The README of `shopping_agent_sdk`, the package for that runtime, gives two conditions: choose it when your host application consumes a finished turn, and when the SDK's loop is what you build on. A finished turn matters because this runtime hands back presentation payloads after the turn, in `result.ui`, and has no partial-card stream. The agent's definition does not decide the choice, since the package uses the same static prompt, skills, tool contracts and executor as `runtime-messages-api`.